Every request that Marcus sends to Claude Code ends with the same line: "Don't change anything yet, just tell me what you would do." He works on a data pipeline and likes to read the approach before any code is modified, but retyping the warning is tedious and he sometimes forgets it.

Plan mode replaces that habit. It is one of Claude Code's permission modes, the settings that determine how much Claude may do without asking. In plan mode Claude proposes its changes, and Marcus approves them before anything changes. To use it, he presses Shift+Tab until he sees "plan", then describes the change he wants, such as splitting a transformation step in two. Claude responds with a full proposal before a single file is touched, and the work waits for his approval.